**Missing and `null` mean the same thing for `prev_page`, right?** *I'm typing the Managed Agents list responses and would like to collapse both into one "no previous page" case.*

They carry different information. In Claude Managed Agents (beta) list responses, `prev_page` is the cursor for going back a page, and it has three states:

- A cursor value: a previous page exists, and you pass the value as the `page` query parameter.
- `null`: the endpoint supports backward pagination, and this is the first page.
- Absent: the endpoint doesn't support backward pagination at all.

Currently only `GET /v1/sessions` pages backward, so only it returns the field. Make the field both optional and nullable if one type covers several endpoints.